A lab manager has finished setting up an analysis computer for a new hire. Before anyone loads real samples onto it, she wants a trial run showing that the pieces work together.

The installation guide of the nextflow-development skill in Anthropic's bio-research plugin verifies a Nextflow installation by running the nf-core demo pipeline and then looking at its output:

```bash
nextflow run nf-core/demo -profile test,docker --outdir test_demo
ls test_demo/
```

The first command runs the pipeline `nf-core/demo` with two profiles, `test` and `docker`, written together with a comma after `-profile`. The `--outdir test_demo` option names the folder for the results. The second command lists the contents of that folder so that she can see what the run produced. Since the run uses the `docker` profile, she sets up Docker first.